Midway through planning a refactor, Arjun sends Claude a question from the architecture page he published earlier, and the thread stays quiet. That page is a Claude Code artifact, a live web page on claude.ai, and his session is in plan mode, one of Claude Code's permission modes. Automatic replies to artifact comments, available in Claude Code v2.1.228 or later, pause in plan mode. The session shows `Comments are waiting on Artifact: <name>`, and Claude doesn't reply yet.

Getting the answer takes two steps: Arjun leaves plan mode, and then he asks Claude to read and reply. Leaving plan mode alone isn't enough. He may not see the notice for every comment, so a missing notice doesn't mean that no comments are waiting.